**Once I've overridden a rate limit on one of our workspaces, can I clear it with the same Claude API call that set it?**

Yes. Set Workspace Rate Limits, a beta endpoint of the Claude API, both sets and clears rate-limit overrides. Each call applies to one rate-limit group in a workspace:

```
POST /v1/organizations/workspaces/{workspace_id}/rate_limits/{rate_limit_id}
```

To see a workspace's rate limits, use the companion endpoint List Workspace Rate Limits:

```
GET /v1/organizations/workspaces/{workspace_id}/rate_limits
```

The `GET` request needs only the workspace ID in its path, while the `POST` request takes both the workspace ID and the rate limit ID.